To record which standard a math lesson addresses, Claude copies the CCSS-M (Common Core State Standards for Mathematics) standard word for word into `shared.standard_code` and `shared.standard_text`. The context or hook that frames the problems for every tier goes into `shared.anchor_task`, while `shared.subject` takes the value `"Mathematics"`. These assignments belong to the math mapping for `differentiation.json` in Anthropic's `k12-lesson-differentiation` skill.